A charity volunteer has just added a traffic-reporting plugin to Claude and nothing is linked yet. He has two jobs ahead: hooking up the charity's accounts, and later showing the trustees how this quarter compares with the last.

The Windsor.ai for Web Analytics plugin splits those jobs between two skills. The web-analytics-get-started skill sets the plugin up and gets to a first answer. It covers signing in to the Windsor.ai web analytics MCP server and connecting or reconnecting sources such as Google Analytics 4 and Google Search Console. The web-analytics-insights skill is for the reporting: it reports, ranks, compares and trends website and search performance across sources, among them Google Analytics 4, Google Search Console, Google Business Profile, Bing Webmaster Tools and PageSpeed Insights. The volunteer begins with the first skill and uses the second for the trustees' comparison.